`agents.create()` in Claude Managed Agents (beta) is setup code, and `sessions.create()` is runtime code. The first belongs in a setup script or in a guarded block, which persists the returned agent ID to a config file, an env var or a secrets manager. In Python the guard looks like this:

```python
if agent_id is None:
    ...  # call agents.create() and persist the returned ID
```

Every run then loads the saved ID and calls `sessions.create()`.